A diner left five stars and praised the dumplings. The draft reply, written by Claude in the restaurant's app on Claude Platform, opened with an apology. The manager, Lin, checked the prompt and saw that every sample exchange she had supplied came from her folder of unhappy reviews.

Examples in a prompt, which are pairs of a message and the reply wanted, should include different kinds of messages like the ones Claude will answer, such as a complaint, a compliment and a question. If every example answers a complaint, Claude might apologize to a happy customer, because Claude can copy anything the examples have in common.

Lin keeps one complaint about a long wait. She replaces the others with a compliment on the noodles and a question about vegetarian dishes, each followed by the reply she actually posted.